**Why an unpinned Claude Code session on Amazon Bedrock runs an earlier model**

A notice at launch, followed by a session on an earlier model version or on a Sonnet model, means that nothing is pinned and the Amazon Bedrock account lacks Claude Code's default model. Sonnet is chosen when the account has no Opus version available. There are two ways to make the notice go away: pin a version of the model it mentions, or enable that model in the account. This fallback is part of Claude Code's startup model checks.